Every week a yoga studio manager retypes the same welcome message, changing only the new member's name. He wants one reusable layout with a blank that gets filled in, plus a near copy for a second studio location.

Email templates in the Resend connector for Claude do this. The connector can create, list, get, update, publish, duplicate and remove templates, and it supports composing template content. A blank to fill is written as a placeholder in triple curly braces:

```
{{{VARIABLE}}}
```

He asks his AI agent to create the welcome template and compose its content with a placeholder where the name belongs, then to publish it. For the second location, he asks for a duplicate and updates the wording. The related Resend tools include `create-template`, `compose-template` and `duplicate-template`.